A video-production agent starts a slow render and keeps talking with the editor while it runs. After the long session is summarized, the code trims history to the summary plus the last three messages. When the render reports back, the request fails with an `unexpected tool_use_id` error.

The agent combines async tools with threshold compaction, the beta Claude Messages API feature (header `compact-2026-01-12`) that returns a summary in a `compaction` block. Before trimming, it needs two extra checks at each compaction.

First, was a tool call still running at the block? A call is running while its latest `tool_result` before the `compaction` block has `status: "running"`. Second, does one of the last three messages hold a `tool_result` for a call from before them?

If either is true, the calls need the original messages. The agent keeps its message list, appends the response, and continues the request.